Mei runs developer tooling at a logistics company, and her director asks what she would bring back from a conference session before approving the time away. She needs a concrete outcome to put in the request.

She finds one in the description of the 45-minute Code with Claude session on running Claude Code in Amazon Bedrock. It says: "You'll leave with a working, team-tuned agentic dev environment on Bedrock."

The listed activities show how attendees get there. They stand up Claude Code in Amazon Bedrock, they teach it their team's conventions with CLAUDE.md, and they turn everyday workflows into reusable agent skills. In her request, Mei quotes the promised result, a working agentic development environment on Bedrock tuned to a team, and attributes that promise to the session description.